Once a preflight check has produced its final report and applied readiness gates, one step remains in the Zoom Probe SDK lifecycle: stopping and cleaning up. The probe-sdk skill, which is the Probe SDK reference in the Zoom plugin in Anthropic's knowledge-work-plugins repository, lists four names for this sixth and final step.

```text
stopToDiagnose
stopToDiagnoseVideo
releaseMediaStream
cleanup
```